Authenticating to a Model Context Protocol (MCP) server that backs Claude Managed Agents (beta) custom tools is set up on the MCP transport, through an option whose name varies by language. A Rust client uses `.custom_headers()`, a PHP or Ruby client sets `headers`, and a Java client uses `.customizeRequest()`. In C# the option is `AdditionalHeaders`, in Go `HTTPClient`, in TypeScript `requestInit`, and in Python `http_client`.